A brand manager at a sneaker label sends many near-identical warning letters to copycat sellers. She is tired of the check that appears before each final draft and looks for a way to turn it off.

No such switch exists in the `/ip-legal:cease-desist` skill, part of the ip-legal plugin in Anthropic's claude-for-legal repository. The check is the send-mode gate. It runs before any final draft of a cease-and-desist letter is written to disk, and it surfaces the approver and automatic escalations from the approval matrix in the user's practice profile. The skill says that the gate "runs every time." It provides no `--skip-gate` flag, and it adds that even with such a flag it would log the skip in the draft file. The gate also runs anew when a firm response to an incoming letter is handed to `/ip-legal:cease-desist --send`.